**Staying on chart 2 or moving to chart 3 for an MCP tunnel**

Keeping a Claude Enterprise MCP tunnel on Helm chart 2 takes the chart address containing `mcp-tunnel`, even if the install has a different name, and values without `tunnel.connectTokenSecret`. Adopting chart 3 means using the address with `tunnel` and going through the upgrade from research preview with a new `values.yaml`. Either path clears the setup error `this release runs chart 2.x, and this is chart 3.x`.